Answers that skim the surface of a hard problem may signal that Claude Opus 4.8 is running with too little effort, the parameter that tunes intelligence against token spend. Even moderately complex tasks face some under-thinking risk at `low`. Move to `high` or `xhigh` in preference to working around it with prompt wording. The exception is a latency requirement that pins the setting at `low`, in which case a targeted line can go into the prompt:

```text
This task involves multistep reasoning. Think carefully through the problem before responding.
```